A 400 error from the beta Claude Managed Agents create-session call on Amazon Bedrock can come from how the session's IAM role was specified. That role, which lives in your account, has a current field, `execution_identity`, and an older one that follows the same rules. Supplying the two together fails. So does the fragment below, because an empty value does not leave the field out; remove the key instead. The older field is `role_arn`, capped at 2048 characters.

```json
"role_arn": ""
```